`runner.feed_messages` is the Ruby SDK's way to take over from the Claude API tool runner (beta), which otherwise executes Claude's tool calls automatically. Call it inside `each_message`, passing the assistant message and your own tool results:

```ruby
runner.feed_messages(
  { role: "assistant", content: message.content },
  { role: "user", content: tool_results }
)
```

This stops the tool function. The turns handled this way are not counted by `max_iterations`, the setting that bounds the loop, so keep your own count of them.